Devon teaches seventh-grade science. His sister, a university lecturer, has Claude through her campus, and he wonders whether he should look for the same program to help with lesson planning at his middle school.

His sister's campus uses Claude for Education, which is aimed at universities and is set up by a university's Admins, Owners, and Primary Owners. Devon works in K-12 (kindergarten through twelfth grade), and Anthropic has a different product for him: Claude for Teachers, which is built for K-12 educators. He can get started at claude.com/solutions/teachers.

The dividing line is the level of the institution. An elementary, middle, or high school teacher chooses Claude for Teachers, and a university chooses Claude for Education.